**My Terraform-defined Claude agent uses the whole agent toolset. Can I disable only web search and web fetch, or is it all or nothing?**

You can switch tools off one at a time. In the Anthropic Terraform provider (beta), put a `configs` list inside the `agent_toolset_20260401` entry of the `anthropic_beta_agent` resource. Each item in that list is keyed by the tool's name:

```hcl
tools = [{
  agent_toolset_20260401 = {
    default_config = { permission_policy = { auto = {} } }
    configs = [
      { web_fetch = { enabled = false } },
      { web_search = { enabled = false } },
    ]
  }
}]
```

Here `web_fetch` and `web_search` each get their own entry with `enabled = false`. The `auto` policy shown in `default_config` can pause a call until your client approves or denies it.